Getting thinking blocks to show up reliably from Claude Sonnet 5.5 depends on both the prompt and the effort level, since the model's adaptive thinking can decide that no reasoning is needed. A prompt with something to work out helps, and so does higher effort. Both appear in the examples of the extended thinking notebook in the Claude Cookbook: the prompt is a small constraint-satisfaction puzzle about scheduling talks A through E, and the Python request raises effort from the default `"high"` with this argument:

```python
output_config={"effort": "xhigh"}
```